Reading activity records for a Claude Console organization follows an order. First the Compliance API, which reads records for audits, is turned on. An admin then creates a Console Admin API key, the organization-wide management key. Because it was created after that point, the key can query those records, the Activity Feed, through the Compliance API.